Two QA testers let Claude click through their staging site in the browser. Lucia runs with telemetry turned off and was approving each step in prompts from the browser extension, while her colleague's approvals came from Claude Code. They couldn't work out why the two setups differed.

The feature involved is Claude in Chrome used with Claude Code, and the gap depended on version. Before Claude Code 2.1.251, sessions with telemetry disabled used the Chrome extension's own prompts. Version 2.1.251 (August 28, 2026) changed this so that browser actions always went through Claude Code's permission checks, including in sessions with telemetry disabled.

Lucia runs `claude --version` to see what she has installed. Once she is on 2.1.251 or later, her browser actions pass through the same Claude Code permission checks as her colleague's, and telemetry can stay off.